The term "events" in Claude Managed Agents (beta) covers the messages that pass between your application and the agent: user turns, tool results and status updates. They move in both directions. Your application submits each user message as an event. Claude then runs tools autonomously, and the results come back to the application as a stream of server-sent events (SSE).